Each film shoot at a production studio gets Slack channels that follow a naming pattern, and Claude's configuration reaches them automatically by name. A tools developer wants to update that configuration from code and worries that name-based application locks it.

It doesn't. The mechanism is a Claude Tag channel rule, which applies a Bundle to channels by name, and a rule doesn't stop the Claude Tag API from changing the Bundle. The API, a beta for Claude Enterprise organizations only, can also change a Bundle attached to channels, group direct messages, workspaces or the organization's Slack defaults, meaning Claude Tag's **Slack** page in claude.ai.

The developer can therefore edit the Bundle's instructions, repositories or plugins through the API. Most other attachments, such as one to a project, are unsupported. The on-call Bundle stays locked, and an organization with restricted changes can still be refused.